**Category placeholders in Anthropic's finance plugin**

The finance plugin in Anthropic's knowledge-work-plugins GitHub repository supports accounting work such as month-end close, journal entry preparation and account reconciliation. It is designed primarily for Cowork, Anthropic's agentic desktop application, and also works in Claude Code. Its CONNECTORS.md file explains how plugin files refer to outside tools.

Plugins in this repository are described there as tool-agnostic. A workflow is written in terms of a category of tool, such as data warehouse, chat or project tracker, rather than a specific product. The notation for this is a placeholder of the form `~~category`, which stands for whatever tool the user connects in that category. The placeholder `~~data warehouse`, for example, might mean Snowflake, BigQuery or any other warehouse with an MCP (Model Context Protocol) server.

Six categories are defined for the finance plugin, each with its own placeholder:

- Data warehouse is written `~~data warehouse`.
- Email is written `~~email`.
- Office suite is written `~~office suite`.
- Chat is written `~~chat`.
- ERP / accounting is written `~~erp`.
- Analytics / BI is written `~~analytics`.

Specific products enter through a configuration file named `.mcp.json`, which pre-configures particular MCP servers. Those entries do not limit the choice of tool, because any MCP server in the same category works.

The plugin assists with finance and accounting workflows but does not provide financial, tax or audit advice. Qualified financial professionals should review all outputs before use in financial reporting, regulatory filings or audit documentation.